A brewery's batch-notes assistant has a homemade wrapper named `call_and_print` that developers are supposed to use instead of calling Claude directly. New code keeps bypassing it, so some status codes never get printed.

Middleware in the Anthropic Rust SDK (beta) moves that logic into the client, where it runs around each request. It is an async closure handed to `middleware::from_fn()`:

```rust
let log = middleware::from_fn(async |request, next| {
    let response = next.run(request).await?;
    println!("{}", response.status());
    Ok(response)
});
let client = ClientBuilder::from_env().middleware(log).build()?;
```

The closure receives two arguments. `request` is the outgoing request, and calling `next.run(request)` passes it on and yields the response. After printing the status, the closure hands the response back with `Ok(response)`. The last line attaches the middleware to the client, after which the brewery's wrapper function can go.